The Close MCP server, which connects Close CRM to Claude over the Model Context Protocol (MCP), gives Claude read access to Close data. Its Claude marketplace listing names leads, contacts, opportunities and activities as examples of what can be read. One condition applies to this reading: it is based on the user's own Close permissions.